**Isolating Claude Code on container infrastructure you already run**

Organizations with CI runners or an established container platform usually isolate Claude Code with the tools they have in place. Claude Code is not tied to one particular image: any Docker or OCI image can hold it, and the organization applies its own seccomp profiles, volume mounts, and network policies. The entire Claude Code process, including file tools, MCP servers, and hooks, then sits inside the boundary. This approach is known as the custom container, and it is the route such organizations take most often.